**First `hillclimb` search on tau2-bench retail: result**

Anthropic's first search with the Claude API skill's `hillclimb` command on tau2-bench retail began at Claude Opus 5 with default effort, costing $0.142 USD per task and passing 76.0%. It ended at Claude Sonnet 5 with `low` effort and one cost-neutral prompt edit, at $0.055 USD and 74.3%. Cost per task fell 61%, and the pass rate stayed inside a 2-point band set beforehand. For 10,000 conversations a month, the agent's tokens alone went from about $1,350 USD to $470 USD.